A subscriber whose content was removed after a DMCA §512 notice needs counter-notice text that can go through the service provider's counter-notice intake. Anthropic's claude-for-legal repository supplies a drafting route through the command `/ip-legal:takedown --counter` in its ip-legal plugin. Claude is instructed to show the §512(g)(3) draft as plain text in the chat first, so that it can be reviewed before anything is committed. The primary output file is `<matter-folder>/takedown/<slug>/counter-notice-v<N>.md`.